**Managed `enabledPlugins` doesn't guarantee organization status**

`enabledPlugins` in Claude Code managed settings turns a plugin on, but the plugin can still count as a user's. A directory plugin that misses one of the conditions for counting as the organization's is an example. Its mod, the code it runs inside Claude Code, then runs among users' mods. `prependPlugins` and `appendPlugins` skip it, `allowManagedModsOnly` refuses it, and `allowManagedHooksOnly` keeps it from loading. For the reason, search the user's debug log for a line that starts with the plugin's id and this text:

```text
is enabled by managed settings, but
```